A travel-itinerary agent opens some links without complaint and is refused on others. A museum page found through search loads fine, but a ferry timetable address printed by a script does not.

The difference is where each URL first appeared. On October 7, 2026, the `web_fetch` tool in Claude Managed Agents was limited to URLs that have already appeared in the session, which reduces the risk of data exfiltration. Qualifying places include the text of a user message, a `web_search` result, and a page that `web_fetch` returned earlier.

A URL does not count if it appears only in Claude's own output, the agent's system prompt, an attached document, or the output of a tool such as `bash`, `read`, or an MCP tool. The developer sends the ferry address in the text of a `user.message` event.